Nowhere in this prompt to `claude-opus-5-6` are category, confidence, tags or sentiment mentioned:

```python
feedback_text = "Great product, but the delivery was slow."
messages = [{"role": "user", "content": f"Classify this feedback: {feedback_text}"}]
```

The user turn holds a short instruction plus the comment. The fields to return are named elsewhere, in a Pydantic model:

```python
from pydantic import BaseModel


class Classification(BaseModel):
    category: str
    confidence: float
    tags: list[str]
    sentiment: str
```

In the Claude API's Python SDK, that schema reaches Claude as `output_format=Classification` in `client.messages.parse()`, and structured outputs makes the response follow it.